**`--repository-folder`**

`--repository-folder` tells a runner in a Claude Code self-hosted environment to use a clone located outside its `--base-dir`. Self-hosted environments are in public beta on Team and Enterprise plans. Use the flag at `--capacity 1` and pass the clone's real path:

```
--repository-folder acme/api=/volumes/warm/api
```

For each session, the runner resets the tracked files in that clone. Every runner needs a copy of its own, placed at the same path on all runners. Start each runner on a fresh copy, or, for a runner in a fixed fleet, pre-lock it to one user's account with `--lock-to-account`.